# Troubleshooting: an iOS service is off in the simulator

**Applies to:** the iOS Simulator pane in Claude Code Desktop (public beta, macOS), Claude Desktop v19.28495.0 or later, iPhone and iPad simulators.

**Symptom.** Your app depends on an iOS service such as iCloud or push notifications, and the service is off in the simulator. You may see a **Some services off** button in the pane.

**Cause.** When Claude Code Desktop boots an iPhone or iPad simulator, it can turn off unused iOS services to save memory. Most of them come on automatically once an installed app needs them, but your app may need one that stays off.

**Fix.** Choose by how widely the change should apply.

- *A single service.* In the simulator pane, open **Device > iOS services**, or click **Some services off** if the button is there. Select the service you need.
- *All services in this simulator.* Open **Device > iOS services** and select **Turn all on**.
- *All services in all simulators.* This switch is in the desktop app's settings, not in the pane. Open **Settings > Code** or **Settings > Claude Code**, whichever your app shows, and turn off the **Save simulator memory** toggle.

**If the service still isn't usable.** Open the **iOS services** menu again and read the service's status. **On at next start** means that the simulator must be restarted before the service can be used.

**Side effect to know about.** Claude Code Desktop works with a limit of about one running simulator per 8 GB of your Mac's memory, and a simulator with some iOS services off counts as half a simulator toward it.